A wine shop's pairing suggester runs on the Claude API and passes 88% of its eval. The owner would adopt a new prompt for five more points. Her developer needs to know whether 25 cases run twice each can show that.

He writes three numbers side by side:

- **Noise floor**, the half-width of the paired-difference 95% confidence interval: about ±14 points for 25 cases × 2 reps.
- **Headroom**, the ceiling minus the baseline: 100 − 88 = 12 points.
- **Smallest improvement worth shipping**: 5 points.

If the noise floor exceeds either of the other two numbers, the eval cannot resolve the effect. Here 14 exceeds both 12 and 5. He tells the owner so plainly, with the figures, before tuning begins. He then offers fixes in cost order: more reps, more cases, a pairwise or continuous metric, or trimming to discriminating cases with a full-set confirmation.